**Why the configuration window cannot be edited on a managed device**

An administrator building a new Claude Desktop on 3P (third-party inference) configuration should work from a device free of any managed profile that sets keys beyond the app-behavior keys. On a device where a profile sets even one key outside that group, the in-app configuration window shows what was deployed and accepts no changes. This state is called read-only mode.